**Glossary: the parts of a Compliance API chat message**

The terms below name the fields of one entry in `chat_messages`, the array that the Compliance API's Get chat messages endpoint returns for a claude.ai chat in a Claude Enterprise organization.

**`id`**: The message's identifier, such as `claude_chat_msg_01VnBPkLmtj7YdW5QrXKEA8c`.

**`role`**: The author of the message, `user` or `assistant`.

**`created_at`**: The message's timestamp.

**`content`**: An array of blocks. A text block looks like this:

```json
{
  "type": "text",
  "text": "Can you help me draft requirements for our new dashboard feature?"
}
```

**`files`**: What the user attached, in the form that claude.ai stored it. PDFs, images, spreadsheets and documents belong here, and so do text attachments such as pasted text. The array is typical of user messages but not limited to them: an assistant message's `files` can hold files that Claude gave the user from a session in the cloud.

**`generated_files`**: Files that the assistant made through tool use while the conversation ran. A slide deck, a spreadsheet or a PDF that a tool produced is listed here.

**`artifacts`**: Versioned documents, such as code or Markdown, that the assistant wrote or updated in its response. They typically appear on assistant messages. An entry has four fields:

```json
{
  "id": "claude_artifact_01HqRsTuVwXyZa2BcDeFgH4J",
  "version_id": "claude_artifact_version_01KmNpQrSt3UvWxYz5AbCdEfG",
  "title": "Dashboard Requirements Draft",
  "artifact_type": "text/markdown"
}
```

**`null` array**: The value that any of `files`, `generated_files` and `artifacts` can take in place of a list. A parser has to allow for it on each of the three.